**Q: My colleague is away and her status says to ask in her Claude channel. How do I do that, and where do the answers come from?**

Go to her Slack channel and tag `@Claude` with your question, for instance where a project stands or who owns it. This works because she set up Claude Tag to cover her absence. Claude draws its answer from three places: the handoff message she pinned before leaving, the channel's history, and channel memory, which is what Claude has learned in that channel and carries into later threads. A well-written handoff names who is covering, gives the state of each piece of work, and says what is on hold until she returns.